Skill Creator is a plugin listed in the Claude marketplace, at claude.com/marketplace/plugins/skill-creator. It works on skills themselves, and its listing names three jobs: creating new skills, improving skills that already exist, and measuring skill performance. The plugin therefore covers both the making of a skill and the checking of how well that skill performs. The listing page carries an "Add to Claude" link for the plugin.